A startup founder started data collection for his company's wallets in Tres Finance a minute ago. Claude reported success, yet no numbers have appeared, and he is unsure whether something broke. The delay is expected. The `triggerCommit` mutation, which launches a collection run called a commit, is asynchronous: it enqueues the job and returns without blocking until the job completes. Collection continues in the background.

According to the `tres-data-collection-commit` skill in the TRES Finance plugin for Claude Code, balances typically appear within a few minutes. Full data collection, which gathers transactions as well as balances, can take longer depending on history length and the number of wallets. The mutation returns a `commitId`, and that identifier lets him, or another skill, check the run's status later.